**What does one entry look like in a telemetry destination's workspace list?**

*I'm building a small admin table and want to know which columns I can fill before I run the call. What does a single item contain?*

The example 200 response of the Claude API's List Telemetry Destination Workspaces endpoint, a beta organization endpoint, shows four fields on each entry in `data`:

```json
{
  "data": [
    {
      "created_at": "2019-12-27T18:11:19.117Z",
      "telemetry_destination_id": "telemetry_destination_id",
      "type": "telemetry_destination_workspace",
      "workspace_id": "workspace_id"
    }
  ],
  "next_page": "next_page"
}
```

`created_at` is a timestamp, and `type` has the value `"telemetry_destination_workspace"`. The other two fields, `telemetry_destination_id` and `workspace_id`, identify the destination and the workspace. Entries arrive newest first, so your table can keep the order it receives.